Progressive disclosure keeps Agent Skills, Claude's filesystem-based packages of instructions and resources, from consuming context upfront. A Skill can contain three types of content, and each type loads at its own time. Level 1, the metadata, is always loaded. Level 2, the instructions, enters context when the Skill is triggered. Level 3, resources and code, is loaded as needed.